**How to Install the Language Server for typescript-lsp: npm or yarn**

The typescript-lsp plugin brings TypeScript and JavaScript code intelligence to Claude Code. Its README asks you to install the TypeScript language server globally, and it offers two package managers for the job.

*Step 1: Check your file types.* Compare your project's files with the extensions that the plugin supports. The list consists of `.ts`, `.tsx`, `.mts`, and `.cts`, together with `.js`, `.jsx`, `.mjs`, and `.cjs`.

*Step 2: Choose a package manager and run its command.* The README presents npm first:

```bash
npm install -g typescript-language-server typescript
```

Yarn is given as the alternative:

```bash
yarn global add typescript-language-server typescript
```

The two commands differ in how they request a global installation. The npm version uses `install` with the `-g` flag, while the yarn version uses `global add`. What follows is identical in both: the package names `typescript-language-server` and `typescript`. Because the README offers yarn as a substitute for npm, you run one command or the other.

A general caution from the `claude-plugins-official` repository's README applies before you add any plugin. It says to make sure you trust a plugin before installing, updating, or using it, since Anthropic does not control what MCP servers, files, or other software are included in plugins and cannot verify that they will work as intended or that they won't change.